Olu administers a Bitbucket server for an engineering firm, and the firm's internal certificate authority (CA) signed the server's certificate. A developer sends him a screenshot: her attempt to have a pull request opened for her ended in a complaint about trust.

The screenshot comes from `/ship`, the Claude Code command that opens a pull request or merge request and keeps Claude working on it. On a self-hosted GitLab or Bitbucket server, the message contains these words:

```
because it doesn't trust the server's certificate
```

It is a sign that Claude Code can't use the server's web API yet, and a certificate signed by the company's own CA is one example of a cause. Olu gives the developer the firm's CA file and two instructions. She sets `NODE_EXTRA_CA_CERTS` to that CA file, and then she restarts Claude Code.